Zoom Cobrowse SDK sessions are PIN-based. The SDK, a JavaScript library that lets a support agent view a customer's browser activity live, links the two parties with a secure PIN of 6 digits. The zoom-cobrowse-sdk skill in the partner-built Zoom plugin for Claude lists this under the feature name "PIN-Based Sessions" and describes the PIN's role as the customer-to-agent connection.